**A deny-without-encryption-header policy breaks EFS deliveries**

A bucket policy that denies uploads without an encryption header makes deliveries fail when the S3 bucket serves as storage for Enterprise Frontier Safeguards (EFS) on Amazon Bedrock. An Object Lock default retention has the same effect. AWS accepts a bucket with either setting, so acceptance says nothing about whether deliveries will arrive. Whoever creates the bucket, the platform or its end customer, leaves both settings off.